After every browser action, a farmers-market stall-application bot appends a separate message to its conversation list, and it leaves out the actions it never ran.

Anthropic's example loop for the beta browser toolset, written for the Python and TypeScript SDKs without the tool runner, keeps a stricter rhythm of two messages per turn that has calls. The `assistant` message holds all of `response.content`, not just the calls. The `user` message holds one `tool_result` block for each toolset call of that turn, in the order the calls appeared. Calls skipped after a failure are included, each with its "not executed" error answer.

```python
messages.append({"role": "assistant", "content": response.content})
results: list[BetaToolResultBlockParam] = []
# append one tool_result block per call, run or skipped, in order
messages.append({"role": "user", "content": results})
```

`BetaToolResultBlockParam` comes from `anthropic.types.beta`. Three browser calls in one response therefore produce a single `user` message with three blocks.